**Violation confirmed, but no category matches**

*We found a real violation in a Safety Case, yet none of the categories describes it. I was going to send `undetermined`. Also, how many categories may I list?*

Send `other`. In a response request to the Safety Cases API (beta), `other` is the `policy_categories` value for a violation that no category fits, while `undetermined` and `benign` both return a 400 error.

When `determination` is `violation`, `policy_categories` must hold one to four categories that you confirmed, such as `cyber`. When `determination` is `no_violation`, leave the field out or send an empty list. Check the categories before sending, because a response closes the Safety Case and can't be revised.